The `CLAUDE.md` contributor guide in the anthropics/anthropic-sdk-typescript repository lists error rules that every client library shares. One says that a failure a caller may want to handle separately has a type or value the caller can match on, following the SDK's existing error design. Contributors reuse the existing error types before adding one, although a family of related failures can have its own type. The guide also says to keep the original error as the cause.